**The `aud` claim as the usual EKS failure point**

`aud` is the audience claim in an EKS projected token. When it does not match the federation rule, the Workload Identity Federation (WIF) exchange with the Claude API fails, and this is the most common cause on the EKS side. The default token from IAM roles for service accounts (IRSA) carries `sts.amazonaws.com`. Project a token for Anthropic instead:

```yaml
- serviceAccountToken:
    audience: https://api.anthropic.com
    expirationSeconds: 600
    path: token
```